Ben runs a small, fixed set of hosts for Claude Code cloud sessions and no autoscaling orchestrator, the optional process that starts runners as sessions queue. Developers complain about waiting on busy days, and he would like an alert on queue time.

The Claude Code self-hosted runner, the process that executes sessions in a self-hosted environment (public beta, Team and Enterprise plans), covers this from v2.1.346. Its Prometheus histogram `claude_code_self_hosted_runner_session_queue_wait_seconds` records how many seconds each session waited in the environment's queue before a poll assigned it to that runner. It is intended for queue-time alerting in setups without an orchestrator, and Ben scrapes it from `GET /metrics` on each runner's health port.

One limit shapes how he reads it: sessions that are still waiting aren't sampled. A session stuck in the queue right now adds nothing to the histogram until a runner is assigned it.